**Our Owner finished provisioning Claude Tag's identity. Does that also cover how it behaves in channels, like the standing rules we want it to follow?**

It doesn't. Identity and behavior are configured separately in Claude Tag. The agent identity is the set of accounts Claude acts under in Slack channels: the Claude app in Slack, the Claude GitHub App on GitHub, and a service account in each other connected tool. How Claude conducts itself in a channel comes from three other things, which are its custom instructions (the standing instructions it follows), its plugins, and its channel memory. To give Claude standing rules, set custom instructions rather than looking for them in the identity setup.